A technical writer is asked whether her small team could hand-write a fix guide for every error their product reports. She looks for a company that faced the same choice and finds Vanta's Claude case study.

Vanta's trust management platform runs tests that verify security controls, but detecting a failure did not tell customers what to do next. "Customers had failing tests and didn't know how to fix them, compromising their security and compliance postures," said Iccha Sethi, VP of Engineering at Vanta. Writing the instructions manually was impractical for Vanta's team to maintain at scale, because compliance frameworks involve thousands of controls across multiple cloud providers. Vanta therefore built an AI-powered remediation system that uses Claude to generate custom fix instructions automatically when a compliance test fails.